An organization on a Claude Enterprise plan that wants to see how Claude is being adopted, and to decide how to invest in it, can turn to smart reports. A manager hoping to rate a particular employee's work, or to support an employment decision about that person, should not use them, because smart reports were not built for judging individual performance.